"Do we turn this model down, or do we need a different one?" The question comes up at a podcast network whose show-notes generator calls the Claude API for every episode.

Those are two separate levers on the Claude Platform, with different scopes. Effort adjusts the balance of intelligence, latency and cost inside a single model. Model choice compares options across the Claude model family, where the newest models in Anthropic's cost measurements run, from lowest to highest cost and capability, Claude Haiku 5.5, Claude Sonnet 5.5, Claude Opus 5.5 and Claude Fable 5.2.

Both are tradeoffs, and both can be chosen for each request. If the notes read well and merely cost too much, Anthropic suggests lower effort on the model already in use. If the network is considering a switch, it should compare models on cost per completed task, not per token.